Long sessions are normal for a tax-form research agent, so its developer depends on prompt caching, which lets a request reuse an unchanged conversation prefix. The plan is to add a short hint after each tool round, and the open question is whether old hints should be deleted to save tokens.

They should stay. With turn-scoped system messages in the Claude Messages API (`clear_at: "next_user_message"`, beta header `mid-conversation-system-clear-at-2026-08-21`), an old hint already costs no input tokens once a later user message exists. Keeping it in `messages` means earlier messages don't change, so the prompt cache keeps matching from one request to the next.

Caching is opt-in and requires a `cache_control` field, plus a conversation that meets the minimum cacheable prompt length. The breakpoint cannot go on the hint's own blocks. Put it on the last block of the preceding user turn, or use the top-level automatic `cache_control` field, which skips turn-scoped messages when picking a breakpoint.